Graded risk levels sort user content by severity in a content moderation system built on the Claude API, instead of giving every message a flagged-or-not verdict. Each level can be tied to a different action, and that mapping sets how aggressive the moderation is. One possible policy blocks automatically any query that Claude deems high risk, and flags a user for human review after that user has sent many medium-risk queries.